Warp's internal code review agent drew complaints from the company's engineers, who said it made unhelpful comments and produced low-quality output. It illustrated how a first-pass prompt that gets 80% of a task correct can still create a noisy and annoying experience. The Warp team first tried stopgaps. Manually rewriting the prompt based on observed code review failures made output more usable but didn't scale, while improving context files like AGENTS.md helped but was far from a complete fix.